A Remote Control session, which links Claude Code on your machine to a phone or browser, can start at a time when Trusted Devices isn't required of you. If the Trusted Devices requirement later comes to apply to you, the local Claude Code session carries on, but without Remote Control. Claude Code tells you about the change with this message:

```text
Trusted devices now required — run /remote-control to start a new session
```